Results from one Claude model cannot tell you how another will hold up when asked to think less, so test the one you deploy. On Anthropic's internal defect-search benchmark, Claude Opus 5.5 fell 34 points from `medium` for about a fifth of the cost, whereas Claude Fable 5.2 fell 4.3 points from `high` for 37% less. In research, Opus 5.5 lost 13.3 points from `medium` on DRACO; Fable 5.2 lost 3.3 from `high` on DeepResearch Bench II, where `high` cost 3.2 times as much. Every drop is to `low` effort.